**Restoring replies in a channel blocked by the guest check**

If mentioning Claude in a Slack channel produces a message about being unable to check for guests, the goal is to get an ordinary Claude Tag reply back. Have a Slack workspace admin open Claude for Slack and approve the app again, leaving the current install in place so the new approval goes on top of it. A normal answer to the next mention in that channel confirms that the app now holds the permission it was missing, `users:read`.